**Q: Our platform team wants to script Claude Code settings across the whole organization. Is there an API for that, and what does it cover?**

Yes. The Claude platform has a beta organization API for Claude Code managed settings, and its endpoints all sit under this path:

```
/v1/organizations/claude_code/managed_settings
```

It manages four things. The first two, the organization's managed settings mode and the RBAC Group order (`rbac_group_order`), are handled together at `/configuration`. Settings for individual RBAC Groups live under `/rbac_groups`. The fourth is the default settings at `/rbac_group_default`, which members who belong to no group in the order receive when the organization is in `rbac_groups` mode.